**How developers opt in to experimental Claude API features**

Before a new model capability or an experimental feature becomes part of the standard Claude API, developers can already access it by naming it in a beta header. MCP tunnels on Claude Platform, a research preview for calling Model Context Protocol servers on a private network, show the mechanism at work. A Messages API request that uses a tunneled server can send `mcp-client-2026-09-15` in the `anthropic-beta` header; `mcp-client-2026-11-21` and `mcp-client-2025-11-20` are accepted alternatives.